Early turns of a short Claude conversation on a message thread (beta, header `message-threads-2026-08-12`, which keeps Messages API conversations on the server) may go uncached even when every request sends a top-level `cache_control`. What matters is the combined size of the whole conversation, `system` and `tools`, and not the size of the few messages in one continue request. Caching can't begin before that total reaches the minimum cacheable length.